**Rolling out Claude Code plugins to users without git-host accounts**

Some members of an organization may lack an account on the git host that stores the company's private plugin catalog. That matters for Claude Code, because cloning a git-based marketplace happens with git on each user's machine, using whatever credentials are stored there and never prompting for any. Read access to the private repository is therefore needed per user. For people without git-host accounts, the alternative is a seed.